Version pinning in Claude Managed Agents (beta) ties a session, an agent instance within an environment, to one specific version of its agent. In the Python SDK, `agent` is passed as an object with `type`, `id` and `version` instead of a bare ID string:

```python
pinned_session = client.beta.sessions.create(
    agent={"type": "agent", "id": agent.id, "version": 1},
    environment_id=environment.id,
)
```

Pinning gives exact control over which version runs and allows rollouts of new versions to be staged independently. Most session samples need changes on Amazon Bedrock.